A consultant named Adaeze is preparing a one-page briefing for a client who keeps data in several clouds. The client asked a simple question: which jobs does this backup vendor's add-on for Claude actually cover?

The Eon plugin in the Claude marketplace includes five skills, each a named unit of help for one kind of job:

- `aws-onboarding` connects AWS source accounts to the Eon platform.
- `backup-policy-creation` walks through creating a backup policy in Eon.
- `cost-explorer-query` answers questions about cloud-resource consumption.
- `gcp-onboarding` brings GCP cloud accounts onto the Eon platform.
- `ransomware-remediation` investigates ransomware, malware, and data-anomaly findings and builds a remediation playbook.

Adaeze lists all five in her briefing and adds that the plugin also contains the Eon connector, which connects to mcp.eon.io.